`lifecycle { prevent_destroy = true }` and the Anthropic Terraform provider's `deletion_protection` argument differ once a resource block is deleted. Only `deletion_protection` continues to hold then, since the provider reads its value from state. While it is on, a plan fails if the protected resource would be destroyed, whether by `terraform destroy` or by the missing block. In either case nothing is destroyed.